**Q: The bucket lives in the customer's Google Cloud project, so surely it counts as theirs and can sit beside their other EFS buckets?**

That assumption is mistaken. With Enterprise Frontier Safeguards (EFS, beta) on Claude Models on Google Cloud (Google managed), a bucket that your platform sets on an end customer's user profile counts as yours. A Google Cloud project can hold EFS buckets for only one organization, so ask what the project has held recently. If any other organization has had EFS buckets there in the last 33 days, have the end customer use a separate project. The other organization might be the end customer's own, or it might be another platform's.